**Q: I'm looking at my Claude Code cloud session in the browser and want to carry on in my terminal. Is there a ready-made command somewhere so I don't have to assemble it myself?**

There are two places to get one. At claude.ai/code, open the session menu, select **Open in > Terminal (copy command)**, and paste the copied command into your terminal.

Alternatively, type `/teleport` inside the cloud session itself. It gives you the command for that session, in this form:

```bash
claude --teleport <session-id>
```

Run that command from a checkout of the session's repository. A fork doesn't qualify, and your Claude Code CLI must be signed in to the same claude.ai account as the cloud session.